Some Claude Console organizations under a parent organization do not follow the usual Compliance API setup steps at all. For these linked organizations, the API was switched on by agreeing to terms, so the standard procedure is skipped. The agreement that has this effect is acceptance of the Enterprise Frontier Safeguards (EFS) and Enterprise Data Controls terms.